**Placing `anthropic-beta` among the usual request headers**

`anthropic-beta` sits next to the authorization, version and content type headers of a Claude API HTTP request, and its value names the experimental feature to enable:

```http
POST /v1/messages
Authorization: Bearer YOUR_API_KEY
anthropic-version: 2026-10-21
anthropic-beta: BETA_FEATURE_NAME
content-type: application/json
```

`BETA_FEATURE_NAME` is a placeholder. The real value is the exact beta name stated in the documentation of the feature being used. The other headers remain in the request, since the beta header is an addition to them.